Handling a send-to-user tool, a client-side tool through which a long-running Claude Fable 5 agent messages the user mid-task, takes two steps in the application. When Claude calls the tool, the application renders the tool's input directly in its UI, since that input is the message to display. It then returns a simple acknowledgement as the tool result. The content arrives intact because tool inputs are never summarized.